Prospective members email a climbing gym asking about memberships and tours. The gym's Ruby back office needs each message reduced to a name, an address, the plan mentioned and whether a visit was requested.

Structured outputs in the Claude Ruby SDK return this as a typed object. The pattern is to define a model class, create a client, pass the class as the output format and read `parsed_output`:

```ruby
class ContactInfo < Anthropic::BaseModel
  required :name, String
  required :email, String
  required :plan_interest, String
  required :demo_requested, Anthropic::Boolean
end

client = Anthropic::Client.new

message = client.messages.create(
  model: Anthropic::Model::CLAUDE_OPUS_5_6,
  max_tokens: 1024,
  messages: [{
    role: "user",
    content: "Extract the key information: Mia Torres (mia@example.com) " \
      "asks about the Family plan and wants a tour on Friday."
  }],
  output_config: { format: ContactInfo }
)

contact = message.parsed_output
```

The SDK builds the JSON schema from `ContactInfo`. A refusal or the token limit can end a response early, so the stop reason deserves a check before `contact` is saved.